**One header for API keys and auth tokens**

API keys and auth tokens share a header in the Anthropic SDKs that use Claude API version `2026-10-21`. Tokens given through `auth_token` (Python, Ruby), `authToken` (TypeScript, Java, PHP) or `AuthToken` (C#) were already sent in `Authorization`, and keys now go there as bearer tokens. A key takes this route whether it comes from the `ANTHROPIC_API_KEY` environment variable, from Java's `anthropic.apiKey` system property, or from code. In code, that means Go's `option.WithAPIKey`, C#'s `ApiKey`, `apiKey` in PHP, Java and TypeScript, and `api_key` in Ruby and Python.